An Enterprise organization may want desktop extensions to stop working for its accounts in Claude Desktop, not just be narrowed to an approved list. Claude has a beta control for that, and it is set either by an Owner or by a member holding a custom role with **Owner access**. It turns off even the extensions that the organization has listed as allowed, requires version 4.29.0 or later of Claude Desktop, and is limited to Enterprise plans. Its name is Block all.